# Claude and Sendbird Compared: Who Does What in Lotte Homeshopping's Moni

Lotte Homeshopping, a Korean home shopping operator, runs its partner assistant Moni on two products. After several months of evaluating numerous solutions, it chose Claude, Anthropic's AI model, deployed through Sendbird, a messaging platform. Anthropic's case study separates their roles.

**Claude's part.** Claude powers the conversational experiences. The case study ties it to the first strength behind the choice, accuracy and judgment, because quality assurance (QA) work demands both when reviewing documentation and product specifications. The case study says Claude consistently showed the precision the company required, without naming a model version.

**Sendbird's part.** Sendbird handles messaging infrastructure, security and delivery mechanisms. Oh Ju-young of Lotte Homeshopping said that, unlike other AI services, Sendbird "comes with built-in features like two-factor authentication and message filtering by default." In Oh's account, those defaults let the company implement the service while meeting the high security standards required of a large enterprise.

**The combination's part.** Two further strengths are credited to the solution and platform. One is access management: partner access controls were handled while complete data validation was ensured for each product. The other is scalability, meaning clear pathways to expand AI services across departments.

**Against the alternatives.** Oh Ju-young said that tests and proofs of concept (POCs) with several chatbot providers had left the company "quite disappointed," and that Sendbird's accuracy and flexibility, paired with Claude, solved problems the others could not.